**Q: Code review question. A colleague rebuilds Claude's thinking block from just its text when posting tool results. Same words, so it's equivalent, right?**

No, request a change. When thinking is on and a Claude API client posts a `tool_result`, it has to include the entire thinking block that accompanied that tool request, unmodified and with its signature. A block rebuilt from the text alone leaves the signature out, and the API relies on cryptographic signatures to verify that thinking blocks are authentic.

Have the code keep the block exactly as the response delivered it and send that back. The requirement holds even on Claude Haiku 4.5, which strips previous thinking blocks, because the block is dropped only at the next `user` turn, after the tool use cycle has completed.